**`workspaces.members.add` and `workspaces.members.list` (Anthropic TypeScript SDK, beta)**

`client.beta.organization.workspaces.members.add` adds a user to a workspace. In the Anthropic TypeScript SDK this beta method sends POST `/v1/organizations/workspaces/{workspace_id}/members` and returns a `BetaWorkspaceMember`. Its companion, `client.beta.organization.workspaces.members.list`, sends GET to the identical path and returns the workspace's members as a `BetaWorkspaceMembersPage`. The workspace ID is the first argument of both, followed by a parameters object.

```ts
client.beta.organization.workspaces.members.add(workspaceID, { ...params })  // BetaWorkspaceMember
client.beta.organization.workspaces.members.list(workspaceID, { ...params }) // BetaWorkspaceMembersPage
```